# Self-test: running self-hosted Claude Managed Agents on Docker Compose

Try each question before reading its answer.

**1. A machine has the standalone `docker-compose` command, `openssl` and four Arm CPUs. What is still missing?**

It needs the latest Docker Engine with the Compose plugin, invoked as `docker compose`, because the older `docker-compose` doesn't qualify. It also needs the `ant` CLI. The hardware is fine: both Arm and x86-64 are supported, and two CPUs is the expected minimum. Only a smaller host has to set `CMA_SANDBOX_CPUS` to its CPU count in `.env`.

**2. Someone trims `.env` and deletes `CMA_PG_USER=cma_server`, keeping the password. What follows?**

The stack doesn't start. That variable names the PostgreSQL database role and is required.

**3. Two seconds after start, this request returns `"status":"degraded"`. Is the server broken?**

```bash
curl -s http://127.0.0.1:8400/cma-server/readyz
```

Not necessarily. The server can report `degraded` for a few seconds while it runs its first checks. Ask again and expect `"status":"ready"`. If `degraded` doesn't clear, or the answer is `"status":"not_ready"`, start troubleshooting.

**4. A script with no interactive terminal must talk to a session. Can it use `ant beta:sessions connect`?**

No, since that command depends on an interactive terminal. The script posts its message through `ant beta:sessions:events send` and then retrieves the answer through `ant beta:sessions:events list`.

**5. The stack has run well for a month. Should it now serve production?**

No. The Compose setup is intended for development on one machine. For production, Anthropic's recommendation is a Kubernetes deployment with the release's two Helm charts.